**Image clarity and the steps after a bad Claude vision answer**

Image clarity affects Claude vision directly: pictures that are sharp, without much blur or pixelation, give the best results. Claude models, Claude Opus 5.6 among them, might hallucinate or err on images that are low-quality, rotated, or very small, meaning under 200 pixels. If an interpretation looks incorrect, the first check is that the image is clear, high-quality and oriented correctly. Prompt engineering techniques come second. A problem that persists can be flagged with thumbs up/down in claude.ai or raised with the support team at support.claude.com.